During a review of SPIFFE federation rules for the Claude API, ask which workloads get in and which of their tokens count. If the answer to the first is the entire trust domain, the rule's `subject_prefix` is something like `spiffe://prod.example.com/*`. If the answer to the second is any JWT-SVID (the signed token holding a workload's SPIFFE ID), even one fetched for a service that has nothing to do with Anthropic, the rule is missing its `audience` matcher. A Workload Identity Federation rule with both traits accepts every workload and every audience at once.